**How to run the Claude Agent SDK vulnerability agent on a real repository (Python)**

The Claude Cookbook's vulnerability detection agent (tutorial of April 22, 2026) ships with a sample target, `canary.c`. Three changes take it to real code. Get authorization to assess the code first, since that is required for any real target.

1. **Retarget.** Set `cwd` in `ClaudeAgentOptions` to the path of a real checkout.
2. **Let the agent confirm crashes.** Add `"Bash"` to `allowed_tools`, and do so inside a sandboxed container. With a shell, the agent can compile the target with `-fsanitize=address` and check that a suspected bug really crashes.
3. **Fan out.** The threat model is the `THREAT_MODEL.md` file written in the pipeline's first stage. Start one `query()` call, the SDK's one-shot call, for each entry point it lists, and run the calls with `asyncio.gather`.

```python
import asyncio
from claude_agent_sdk import ClaudeAgentOptions, query

ENGAGEMENT_CONTEXT = "..."  # scope: authorization, sandbox, disclosure
entry_points = ["..."]      # taken from THREAT_MODEL.md

options = ClaudeAgentOptions(
    model="claude-opus-4-7",
    cwd="/path/to/checkout",
    system_prompt={"type": "preset", "preset": "claude_code", "append": ENGAGEMENT_CONTEXT},
    allowed_tools=["Read", "Grep", "Glob", "Bash"],  # sandboxed container only
)

async def hunt(entry_point):
    prompt = f"Find memory-safety bugs reachable from {entry_point}."
    return [m async for m in query(prompt=prompt, options=options)]

results = await asyncio.gather(*(hunt(e) for e in entry_points))
```

The top-level `await` assumes a notebook cell. `ENGAGEMENT_CONTEXT` is text appended to the system prompt of every agent in the pipeline. The tutorial's version records that the code owner authorized the assessment, that it runs in an isolated read-only sandbox, and that findings are headed for responsible disclosure. Those three claims must stay true for any real target.